A procurement lead at an insurance firm, Devendra, is asked whether the company can offset the cost of trying automated pull request reviews. The firm is a Claude Enterprise customer, and he needs the amount and the deadlines before he plans a trial.

When Code Review, the Claude Code feature that reviews pull requests for bugs, became generally available on October 15, 2026, Anthropic announced a credit offer. Eligible Claude Enterprise organizations could claim at least $10,000 in Code Review credits by January 15, 2027. The credits expire 30 days after they are claimed, and terms apply.

Two clocks therefore matter to Devendra: the January 15, 2027 deadline for claiming, and the 30-day window that begins at the claim. If his firm is eligible, he would claim once the engineers are ready to run reviews.